Support staff at a pet-sitting marketplace match odd Claude replies to specific calls using a printed ID and body. The async code behind that was written for 0.x of the `anthropic` Python SDK and uses `.with_raw_response`, the accessor that returns the HTTP response object:

```python
raw = await client.messages.with_raw_response.create(...)
print(raw.headers["request-id"], raw.text)
message = raw.parse()
```

On 1.x, `raw` is an `AsyncAPIResponse`, whose body readers are coroutines, and `.text` is now a method. The first line stays as it is and the other two change:

```python
raw = await client.messages.with_raw_response.create(...)
print(raw.headers["request-id"], await raw.text())
message = await raw.parse()
```

`raw.headers["request-id"]` needs no `await`, since headers remain a plain attribute. `raw.text` gains both parentheses and `await`, and `raw.parse()` gains `await`.